**What v2.1.295 means for mod buttons**

Claude Code v2.1.295 is the minimum version for putting more than one plain string inside a button that a mod draws. Mods are Claude Code plugins whose `ui.render` hooks return trees of elements, and the element concerned here is `Button`, through its `children` prop. The requirement covers children other than a single string. Check the Claude Code version you run before giving a `Button` such content, and remember that VS Code substitutes `label` for the children regardless.